A service account (non-human workload identity) created through the Claude API receives the `developer` org-level role unless the request asks for something else. The only other choice is `admin`, and that choice comes with a condition: an interactive credential may be needed, either a Console session or a user OAuth token. The role is picked with the `organization_role` parameter in the body of `POST /v1/organizations/service_accounts`, the Create Service Account endpoint.